Calls to `web_search`, `web_fetch`, `advisor`, `code_execution`, `bash_code_execution`, `text_editor_code_execution`, `tool_search_tool_bm25` or `tool_search_tool_regex` share one content block type in the Claude API's beta Messages endpoint. Its identifier starts with `srvtoolu_` followed by letters, digits or underscores (`^srvtoolu_[a-zA-Z0-9_]+$`), its `input` is a map, and its `name` must be one of those eight strings. The block has `type: "server_tool_use"` and the schema name `BetaServerToolUseBlockParam`; it may also include `caller` and `cache_control`.